Frustrated that commit signing fails when Claude runs it, a developer on a Mac decides the quickest fix is to let `git commit` skip the restrictions entirely.

In Code sessions of Claude Desktop on Claude for Government, that means adding it to `sandbox.excludedCommands` in a Claude Code settings file, which makes the command run outside the shell sandbox. The approach opens an escape route. Sandboxed commands can modify files that git executes during a commit, such as hook scripts stored in the working tree. An exempted `git commit` would then execute that code outside the sandbox.

When the real problem is reaching a signing agent, macOS offers an option that keeps the command inside the sandbox: list the agent's socket path under `sandbox.network.allowUnixSockets`. That lets every sandboxed command in the user's Code sessions ask the agent to sign or authenticate.